**Q: I've got a worksheet of ten math problems. Better to send Claude one at a time so it can focus, or all together?**

Send them all together. When you have several related tasks or questions, grouping them in a single message makes better use of your Claude usage limits than sending a separate message for each. For your worksheet, that means pasting all ten problems into one message instead of spending ten messages on them. The same batching approach applies to any set of similar requests, such as a handful of related questions about one topic.